Some Claude Code and Cowork features work for members with no Owner switching them on, even though the Business Associate Agreement (BAA) with Anthropic doesn't apply to them. This holds in Claude Enterprise organizations that have applied the HIPAA configuration, the setting that brings local sessions under the BAA. The Owner's task is to tell members that protected health information must stay out of anything marked Available and also Not covered. Local MCP servers belong to this group, and so do the VS Code and JetBrains extensions for Claude Code.